`daily-production-report`, in the Claude for Manufacturing plugin, requires a consolidated dataset from the `data-consolidate` skill as its primary input. It runs on export-only data and writes nothing to any system of record. When connectors are present, it reads the ERP (Oracle NetSuite or Infor M3) for standard cost and open work orders. It also reads a connector to a CMMS, the plant's maintenance management system, for maintenance work orders in progress; Limble is the worked example. Without a CMMS connector, it uses the maintenance export.